**A one-launch clean test of Claude Code in Bash or Zsh**

To try Claude Code without your user or project configuration, and without affecting later launches, Bash and Zsh users need two commands. Make sure that no Claude Code session is running, then enter an empty directory:

```bash
mkdir -p ~/claude-clean/empty && cd ~/claude-clean/empty
```

From the same shell, launch with a fresh configuration directory and project configuration off:

```bash
CLAUDE_CONFIG_DIR=~/claude-clean/config claude --setting-sources user
```

Any managed settings remain in effect. Only this single launch sees the value given to `CLAUDE_CONFIG_DIR`.